Under the deck-refresh skill in Anthropic's pitch-agent plugin, derived numbers are the user's decision. Derived numbers are figures computed from another value, such as growth rates and share percentages. In Phase 1, when Claude gathers the new data, the skill has it ask whether these should be recalculated or left alone if an underlying figure like revenue moves. The skill describes this as a judgment call for the user to make, and it tells Claude not to recalculate such figures unless asked.